Giving a model high-level context about the problem is a helpful prompting tactic for calibrating its outputs, Anthropic's authors reported finding in the November 12, 2025 article "Improving frontend design through Skills." They applied the tactic to frontend design: Claude first receives a general account of the problem and what is being solved for, and targeted advice on each design dimension follows. The prompt arranged in this order is `<frontend_aesthetics>`.